**Keeping a renamed marketplace from taking another's place**

A change to the `name` in a plugin catalog's `marketplace.json` could let it silently replace a different marketplace. Claude Desktop on 3P can guard against that: the administrator states the name in the marketplace entry, and any fetch that returns something other than that exact name is rejected. The field for this check is `expectedName`, as in this fragment of an entry:

```json
"expectedName": "acme-internal"
```